A travel company has just heard from its Anthropic account team that it is eligible to use Claude Opus 5.6 under legacy zero data retention (Legacy ZDR). The developer has an internal fare-analysis assistant ready and asks whether paperwork still stands in the way of this and later products.

For the company's own internal use, nothing further needs signing with Anthropic. The same holds for non-promptable offerings. This is true whether the company reaches the model directly or through a cloud provider, provided the Anthropic account team has confirmed eligibility.

Promptable offerings are treated differently. Before using Claude Opus 5.6 under Legacy ZDR in one, the company must accept the Platform Zero Data Retention terms, unless terms it already signed cover the model. The internal assistant can ship now. Requests that use Enterprise Frontier Safeguards and apps that use App Attest fall outside these rules.